Outgoing requests deserve assertions as much as replies do: a test may want to confirm which parameters the code put into a Claude API call. The beta Anthropic Rust SDK supports this when the `test-util` Cargo feature is on, because its mock keeps a record of the requests that reach it.

```rust
let api = MockHttpClient::new();
api.push_message(Message::mock("Hi!"));
let message = api.client().messages().create(params).await?;
assert_eq!(api.last_request().json()["max_tokens"], 1024);
```

Here `params` was built with `.max_tokens(1024)`. The most recent request's JSON comes from `last_request().json()` on `MockHttpClient`.